Anthropic's doc-coauthoring skill, a document-writing workflow for Claude kept in the anthropics/skills GitHub repository, covers the case where a user doesn't know what sections their document needs. Claude is instructed to suggest 3-5 sections appropriate for the document type, basing them on that type and on the template. It then asks whether the structure works or whether the user wants to adjust it.